`AnthropicBedrockMantle` and `AnthropicBedrock` are the two Amazon Bedrock clients in the Anthropic TypeScript SDK, and each is paired with one endpoint. `AnthropicBedrockMantle` works with the `bedrock-mantle` endpoint. `AnthropicBedrock` works with the `InvokeModel` API on the `bedrock-runtime` endpoint. A single package contains both, so the install step is identical whichever path an application takes:

```bash
npm install @anthropic-ai/bedrock-sdk
```